**New to Claude Managed Agents here. My agent kicked off some background workflows. How do I stop them, and how do I get them going again if I only interrupted?**

Both go through the agent. In Managed Agents (beta), each background execution is called a workflow run, and you stop runs by asking for it in a `user.message`. In Python:

```python
client.beta.sessions.events.send(
    session_id,
    events=[
        {
            "type": "user.message",
            "content": [{"type": "text", "text": "Stop your workflow runs."}],
        },
    ],
)
```

A run stopped this way finishes with a `result` of `{"type": "stopped"}`.

To pick the work back up after a `user.interrupt`, send the same kind of event with text asking the agent to continue its runs. Don't count on them resuming unprompted, since after an interrupt they might be waiting for that message.